A subscription quote for a Zoom Partner is created in the Zoom Commerce API through `POST /commerce/quote` (`createQuote`). Delta quote metrics and the subscriptions in a quote can be previewed through `POST /commerce/quote/preview` (`createQuotePreview`). All of a partner's quotes come from `GET /commerce/quotes` (`getAllQuotes`), and details by quote reference ID from `GET /commerce/quotes/{quoteReferenceId}` (`getQuoteDetails`). The Zoom plugin in anthropics/knowledge-work-plugins files these under the Quote tag.